# How to Inject Custom Media with the Zoom Video SDK for Linux

The singleton-hierarchy guide in the partner-built Zoom plugin (anthropics/knowledge-work-plugins) lists three ways to navigate the Zoom Video SDK for Linux. Helpers are for actions you take yourself, user pipes and delegate callbacks are for data coming from others, and virtual devices in the session context are for custom data you inject. These steps cover injection.

**1. Set virtual devices on the session context before joining.** A virtual device is an object of your own that the SDK uses for audio or video, and the session context is the structure handed to `joinSession`. The order matters: assign the devices first, then join. Use `virtualAudioMic` for custom microphone audio, `externalVideoSource` for custom video, and `virtualAudioSpeaker` for a virtual speaker in a headless setup.

```cpp
session_context.virtualAudioMic = new MyMic();
session_context.externalVideoSource = new MyVideo();
session_context.virtualAudioSpeaker = new MySpeaker();
```

**2. Join the session.**

```cpp
sdk->joinSession(session_context);
```

**3. For a custom share, use the share helper instead.** Share injection does not follow the session-context route that the other three media use. It is a method call on the helper:

```cpp
IZoomVideoSDKShareHelper* share = sdk->getShareHelper();
IZoomVideoSDKShareSource* source = new MyShareSource();
share->startSharingExternalSource(source);
```

The share helper comes straight from the SDK object, as all feature helpers do. Its siblings are fetched with `getAudioHelper()`, `getVideoHelper()`, `getChatHelper()`, `getRecordingHelper()`, `getLiveStreamHelper()` and `getLiveTranscriptionHelper()`. The command channel is reached the same way with `getCmdChannel()`, whose return type is `IZoomVideoSDKCmdChannel*`.